An astronomy club's telescope guide is moving from ordinary Python to asynchronous code. The old version received Claude's answer in pieces with a plain loop, and the volunteer doing the port needs to know what changes.

In the Anthropic Python SDK, passing `stream=True` to `client.messages.create(...)` returns an iterable of Server-Sent Events (SSE), and every event has a `type` attribute. The synchronous `Anthropic` client reads them with `for event in stream:`. For `AsyncAnthropic` the interface is the same apart from two keywords: the `create` call takes `await`, and the loop becomes `async for`.

```python
import asyncio
from anthropic import AsyncAnthropic

client = AsyncAnthropic()


async def main() -> None:
    stream = await client.messages.create(
        max_tokens=1024,
        messages=[{"role": "user", "content": "How do I find Saturn?"}],
        model="claude-opus-5-6",
        stream=True,
    )
    async for event in stream:
        print(event.type)


asyncio.run(main())
```